Computer use is the broadest and slowest way for Claude in the Claude Desktop Code tab to interact with an app, so Claude tries the most precise tool first. A connector handles a service that has one, Bash handles shell commands, the Browser pane or Claude in Chrome handles browser work when available, and the iOS Simulator pane handles running or testing iOS apps. Only when none of these apply does Claude use computer use, for example with native apps, hardware control panels, or proprietary tools without an API.